`client.beta` is the Python identifier that Anthropic's changelog showed Files API and Skills API calls moving away from:

```python
client.beta
```

The entry announcing that both APIs were out of beta was illustrated with a Python diff, a before-and-after view of code changes, described as "Python diff moving Files and Skills API calls off client.beta." Both APIs are now stable.